Halfway through a long job, a core facility analyst's run crashed. He expected to pick up where it left off, but it will not continue from the earlier results.

For nf-core runs in Nextflow, the troubleshooting reference of the nextflow-development skill (bio-research plugin, Anthropic's knowledge-work-plugins repository) lists this under "Resume not working". Its first check is whether the `work/` directory exists:

```bash
ls -la work/
```

If he decides to start fresh, the reference shows how to force a clean restart by deleting the work directory and the Nextflow files whose names begin with `.nextflow`, then running the pipeline again:

```bash
rm -rf work/ .nextflow*
nextflow run nf-core/<pipeline> ...
```

The reference warns that this clean restart loses the cache, so he looks at `work/` first and deletes it only when he accepts that loss.